`.output_config(OutputConfig::new().effort(EffortLevel::High))` sets high effort on a Claude API request in the Anthropic Rust SDK (beta). It can share a builder chain with `.system()`, which sets the system prompt, and `.thinking()`, which here selects adaptive thinking. All three calls go on `MessageCreateParams::builder()` ahead of `.build()`:

```rust
let question = MessageParam::user("Hello, Claude");
let params = MessageCreateParams::builder()
    .model(Model::ClaudeOpus5_6)
    .max_tokens(1024)
    .messages([question])
    .system("Be brief.")
    .thinking(ThinkingConfigAdaptive::new())
    .output_config(OutputConfig::new().effort(EffortLevel::High))
    .build();
let message = client.messages().create(params).await?;
```

The `client` variable is an SDK client created earlier.